`api_keys` is an array in the response of `GET /v1/compliance/organizations/{organization_id}/settings`, the effective organization settings endpoint of Anthropic's Compliance API. It lists the Compliance API keys configured for the organization hierarchy, ordered by creation time ascending. Each object has the `type` "compliance_api_key" and the fields `id`, `name`, `created_at`, `created_by_id`, `is_active`, `scopes` and `expires_at`. The secret value of a key is never included.